A Claude Code routine's token is treated as the key when a request triggers the routine from a `limited` cloud sandbox in Claude Managed Agents (beta). If that token belongs to an organization other than the session's, the request fails with 403. Trusting the other organization does not lift the error. It reaches sandboxes in stages from December 14, 2026.